Before each send, a grant-proposal writing assistant on Claude Sonnet 5.6 shows how large the conversation has grown. The developer treats that measuring call as harmless and gives it no error handling. After a user edits an earlier paragraph, the size display crashes.

The call is the Claude API's `count_tokens` endpoint, and it can return the same 400 as a real request:

```
messages.N.content.M: Invalid `signature` in `thinking` block. The block is bound to a different conversation.
```

This is the history-editing check, which Claude Sonnet 5.6 enforces on every account. It means the system prompt, tool list or an earlier message changed since that thinking block was produced. Repeating the same body never clears it.

The counting path needs a handler too: strip the named block and all later thinking blocks, then retry once. Strip all of them if the history has `role: "system"` messages or two same-role messages in a row. The harness should also stop editing history.